**Plan-first prompting for complex financial analysis with Claude**

Plan-first prompting means asking Claude to outline its approach to a complex financial analysis before carrying it out. Such analyses involve multiple steps, data sources and assumptions, and seeing the plan lets the user catch potential issues before time goes into calculations. The plan also aligns the user's expectations with what Claude intends to do. The technique is especially valuable for valuations, modeling and multi-company comparisons, where methodology choices significantly affect results.